An IT administrator at a logistics company receives a ticket from an analyst: a coworker got a monthly allowance for running Claude from scripts, and the analyst can't claim one. The company has a seat-based Claude Enterprise plan.

The allowance is the monthly Agent SDK credit, available starting June 15, 2026 for Claude Agent SDK and `claude -p` usage. On Enterprise, the amount depends on the kind of plan and seat. Usage-based Enterprise plans come with a $20 monthly credit. On seat-based Enterprise plans, Premium seats come with $200, while members on Standard seats aren't eligible to claim the credit at all. The administrator should look at the analyst's seat type, because a Standard seat on this seat-based plan would explain the missing credit.